**Q: Which sentence starters do students get on the k12-lesson-differentiation science worksheets, and who gets them?**

Every science worksheet from Anthropic's `k12-lesson-differentiation` skill offers the same two, whether it is for Group A (Below), Group B (At) or Group C (Above). They appear after the vocabulary, under the line "You can use these sentence supports:", and read:

- "I claim ____. My evidence is ____. This supports my claim because ____."
- "I thought ____ but I observed ____. Now I think ____."

The first follows the Claim, Evidence, Reasoning structure. The second has students set an earlier idea against what they observed and then state their current thinking.